**Q: If Claude moves a chat into a cloud sandbox partway through, what do history, sharing, and export work from? I administer our Enterprise account and want to know what counts as the record.**

The conversation is the record. In the new unified Claude experience, which Enterprise admins see as Chat and Cowork unified, a conversation starts as a chat and continues in an isolated cloud sandbox when a task needs to run code or work with files. It remains one conversation throughout. Chat history, sharing, export, the Compliance API, and your organization's data retention setting all work from that conversation.